Building an internal dashboard for a translation agency, Lucía needs a database table that tracks each bulk job sent to Claude. She wants to know which columns to create before writing any code.

The answer is the shape of the object returned by the beta Create a Message Batch endpoint, `POST /v1/messages/batches`, which processes many Messages API requests at once. It returns a `BetaMessageBatch` object with ten fields:

- `type`, always `"message_batch"`
- `id`, the unique identifier
- `archived_at`, `cancel_initiated_at`, `created_at`, `ended_at` and `expires_at`, all RFC 3339 datetime strings
- `processing_status`
- `request_counts`, the tallies by status
- `results_url`, the location of the results file

Four columns must allow null values: `archived_at`, `cancel_initiated_at`, `ended_at` and `results_url`. The translated texts themselves are not part of this object; they arrive in the file that `results_url` points to once processing ends.